Each time a player levels up, a tabletop game master bot edits the character sheet that sits in the very first message of the chat, then resends everything to Claude Haiku 5.5. It seemed tidier than repeating the stats.

The edit has a cost. The history includes thinking blocks, the `thinking` content blocks that carry the model's reasoning. A Claude Haiku 5.5 thinking block stays valid only while everything sent before it is unchanged: the `system` prompt, the `tools`, and every earlier message. Rewriting the first message invalidates the blocks after it, which might or might not produce a 400 error.

Conversations should be append-only, so the bot leaves old turns alone and adds the update at the end of `messages`:

```json
{ "role": "user", "content": "Update: Mira is now level 4 with 31 hit points." }
```